A marketing coordinator clicks an old bookmark for the site where she used to make designs and lands in Claude instead. The bookmark is not broken. Anthropic closed the separate Claude Design site at claude.ai/design on December 14, 2026, and going to that address now opens Claude. The reason given in the Claude changelog is that designing no longer needs a separate site, since Claude Design now works inside Claude. To continue her work on new material, she can start a design in any Claude chat, in Claude Code, or from the Artifacts page. New designs open on a full canvas.